**Q: So IDC's connector for Claude just finds the right reports, and I still have to read them myself, correct?**

No. According to Anthropic's October 28, 2026 article, the IDC Quanta MCP connector for Claude, which brings IDC's Quanta technology intelligence platform into Claude, returns finished analysis built on IDC's forecasts and data. An IDC customer describes the market, strategy or purchase they are working on, and the connector delivers the analysis. Reading through long reports is the traditional approach that the article contrasts it with: applying market research used to mean working through those documents to reach an answer such as a vendor shortlist or a competitive brief.